An engineer maintains a code-migration assistant whose lead agent sends copies of itself to scan files for outdated calls. He wants a lower-cost helper for the scanning. In Claude Managed Agents (beta), he creates a second agent on a smaller current-generation model, gives it a narrow `system` prompt and just the tools the job needs, and lists it beside `{"type": "self"}` in the roster, the coordinator's list of agents it may delegate to. With the Python SDK:

```python
worker = client.beta.agents.create(
    name="Code scanner",
    description="Read-only scanner. Give it one well-scoped question.",
    model="claude-haiku-5-5",
    system="Answer exactly the question you are given, with a file path for every claim.",
    tools=[{
        "type": "agent_toolset_20260401",
        "default_config": {"enabled": False, "permission_policy": {"type": "auto"}},
        "configs": [{"name": n, "enabled": True} for n in ("read", "glob", "grep")],
    }],
)
```

In the coordinator's `multiagent` block, `subagents` then carries `"predefined_agents": [worker.id, {"type": "self"}]`.